**New to this: my first call listed some plugins and returned a weird `next_page` string. What do I do with it?**

That string is a cursor, a marker for where the list continues. List endpoints in the Plugins API for Claude Enterprise return up to `limit` rows together with `next_page`. Send the value back, unchanged, as the `page` parameter:

```
GET /v1/organizations/plugins?limit=50
GET /v1/organizations/plugins?limit=50&page=<next_page from the previous response>
```

Each response gives you the cursor for the following request. Repeat until `next_page` is `null`, which marks the end of the list. The cursor is opaque, so don't parse it, modify it, or construct one yourself.